Dev, a mobile developer, works in channels full of automated notifications, and his repository receives a steady stream of automated dependency-update pull requests. He doesn't want those in his morning summary, nor conversations he has already responded to.

The daily-brief quickstart in `anthropics/claude-quickstarts`, a scheduled agent on Claude Managed Agents, handles this in the Exclusions section of its template `preferences.example.md`:

```
## Exclusions

- Skip bot messages, dependabot pull requests, and anything in a thread the reader already replied to.
```

That line tells the agent to skip three things: bot messages, dependabot pull requests, and anything in a thread the reader already replied to. The reader is the person being briefed, here Dev. The agent finds the threads he already answered by using the identity details, including his Slack user ID, in the Reader section of the same file.